**"Yes (qualified)": which features carry it**

"Yes (qualified)" is a zero data retention (ZDR) rating for features that store no prompts or Claude outputs but briefly keep a bounded technical artifact. Two platform features of the Claude Messages API have it, under both Legacy ZDR and Enterprise Frontier Safeguards ZDR (beta):

- **Structured outputs** cache the JSON schema for up to 24 hours since last use. They are HIPAA eligible, and the schema must contain no protected health information.
- **Cache diagnostics** (`diagnostics`) keeps a fingerprint of cryptographic hashes and token-count estimates for comparison with the next request. It is not HIPAA eligible.